Dmitri, a systems engineer at an energy company on Claude Enterprise, wants Claude's member list to follow the corporate directory automatically. Single sign-on already works, so he assumes that he only has to pick a setting.

SCIM directory sync needs one more piece first: a connection between the Identity Provider (IdP) and Anthropic, established before SCIM is enabled. In Claude he opens Organization and access (claude.ai/admin-settings/organization); in Claude Console the equivalent page is Identity and access (platform.claude.com/settings/identity). In the User provisioning section he clicks "Setup SCIM" (or "Manage SCIM") next to SCIM directory sync. He then follows the WorkOS setup guide to configure SCIM in the IdP, copying values from WorkOS into the IdP's Anthropic application.

Organizations using Invite only or Just-in-time (JIT) provisioning skip this step entirely.